**Q: If my MCP SEP doesn't get enough yes votes, it's automatically rejected, right?**

A: No, there are three possible outcomes when Core Maintainers vote on a Model Context Protocol Specification Enhancement Proposal (SEP):

- More than half of the Core Maintainers vote in favor, and the SEP is accepted.
- More than half vote against, and the SEP is marked `rejected`. It does not move forward in its current form, but you can revise it based on the feedback and resubmit it for review.
- Neither threshold is reached, and the SEP returns to `draft` for revision or later review.

The sponsor records the tally, decision, rationale and follow-up on the PR and in the SEP review queue.